**Changing effort mid-conversation without losing the cache**

An agent running on Claude Opus 5, Claude Fable 5.1, or Claude Mythos 5.1 may need a different effort level partway through a long conversation whose prompt is already cached. Placing a message with `role: "system"` and `output_config.effort` in the `messages` list applies the new level to the turns that follow, and the prompt cache stays intact. On both Google Cloud and the Claude API, requests must carry the beta header `mid-conversation-output-config-2026-07-01`. The feature, currently in beta, is called per-message effort.